`isSynthetic: true`, sent on a message together with a `uuid`, starts a synthetic turn whose output can be traced to that message. Version 0.3.265 of the Claude Agent SDK for TypeScript added `user_message_uuid` and `user_message_uuids` to such a turn's first reply and to its result, and both fields name the message that started the turn. The addition covers messages that have both properties:

```ts
{ isSynthetic: true, uuid }
```

The fragment shows only the two relevant properties, not a whole message.